A freelance programmer is writing a Zoom app that shows a yoga studio's logo over the instructor's camera. She wants a dependable signal that the app may start drawing.

The Zoom Apps SDK provides one: the `onRenderedAppOpened` event, which fires when the Layers API rendering context is ready. The Layers API reference in the Zoom plugin's zoom-apps-sdk skill (anthropics/knowledge-work-plugins) calls it the best signal that CEF is initialized in camera mode. CEF, the Chromium Embedded Framework, is the browser engine that camera mode uses, and it takes time to start. Once the event fires, it is safe to call `drawParticipant`, `drawImage` and `drawWebView`.

She lists `'onRenderedAppOpened'` among the capabilities passed to `zoomSdk.config()` and puts her drawing inside the listener:

```javascript
zoomSdk.addEventListener('onRenderedAppOpened', () => {
  // Safe to call drawParticipant, drawImage, drawWebView
});
```